# Permission checks in the Claude Agent SDK for TypeScript, 0.3.347 to 0.3.353

An agent built on the Claude Agent SDK for TypeScript runs under a permission mode such as `auto`, `acceptEdits` or `dontAsk`, and the host application can supply a `canUseTool` callback that tool calls are routed to. Several releases changed which calls are checked and what the checks can see.

The breaking change came in version 0.3.347. Bash commands that are read-only, or that fall under `acceptEdits`, began going to `canUseTool` whenever they contain `$`, brackets, comments, assignments, newlines or non-ASCII letters. Under `dontAsk`, or in an application with no callback, those commands are denied.

Auto mode changed in three steps. Version 0.3.348 made it check an MCP tool that `toolAliases` substitutes for `Bash` in the same way that it checks `Bash` itself. Version 0.3.349 dealt with AskUserQuestion answers marked `replied_in_chat`: Claude is told to wait for the user's message, and auto mode disregards the picks made on the question card until that message arrives. One release earlier, 0.3.348 had introduced a wait of up to 10 seconds for the message before Claude responds. Version 0.3.353 then began showing Claude the block rules from settings and the `disallowedTools` patterns, on every provider, so that it runs into them less often.

One limit concerns what reaches the check. The description of `classifierContext` was updated in 0.3.347 to state that the API's own auto mode check does not receive it. Words that a person typed should therefore be sent as a user message.